**I assumed a Claude Managed Agents team has one roster, shared by subagent spawning and workflow runs. Doesn't my test writer have to be in both?**

No. A `multiagent_20261001` config holds two separate `predefined_agents` lists, one under `subagents` and one under `workflows`, and they can differ. Subagents are agents the coordinator spawns in their own threads, while a workflow run handles work with many pieces.

An engineering lead can spawn a reviewer, a test writer or a copy of itself, yet list only the reviewer for workflow runs. On the Python SDK's beta `client.beta.agents.create` call, with both specialists already created:

```python
multiagent={"type": "multiagent_20261001",
            "subagents": {"type": "enabled",
                          "predefined_agents": [reviewer.id, test_writer.id, {"type": "self"}],
                          "inline_agents": {"type": "disabled"}},
            "workflows": {"type": "enabled",
                          "predefined_agents": [reviewer.id],
                          "inline_agents": {"type": "disabled"}}},
```